A 403 on a Claude API call that updates a memory doesn't mean the agent has lost its memory. In a `limited` cloud sandbox in the Claude Managed Agents beta, those errors are confined to API requests, and file access is left alone. What the agent may read or write in a store is set by that store's access mode, and the files are found in the stores mounted under `/mnt/memory/`.